The `is-this-a-problem` skill in the product-legal plugin of anthropics/claude-for-legal treats "Can we use customer logos on the site?" as a possible trap. By its account, logo use is a separate permission from the contract relationship, and Claude is to flag it as potentially implicating publicity or endorsement rules as well as the customer's own contract terms. The catch question the skill supplies is: "What does the contract say about publicity? Do we have written permission?"